**Q: What share of Stripe's pull requests come from prompts, and where does the work happen?**

About 36% of Stripe's pull requests now start as a prompt, according to the episode of Office Hours with Boris Cherny featuring Stripe CEO Patrick Collison. A pull request is a proposed code change submitted for merging. For these prompt-initiated changes, Claude Code does the work in an isolated dev box. The number is approximate, and it describes how those pull requests begin. Cherny, the host of the claude.com series, created Claude Code at Anthropic.